The Set Up Slack Channel request in the Claude Tag API (a beta for Claude Enterprise organizations only) does its work in two steps. First it sets the channel up, and then it applies the settings that were sent. If the response is a channel setup error, step one succeeded and step two did not. The error body names the cause in `error.details.error_code` and gives the ID of the newly set-up channel in `error.details.slack_channel_id`.